**We've only ever reached Claude through our cloud provider. Must we buy an Anthropic plan before linking that account?**

No purchase is needed to get started. If your company has no Anthropic organization, go to Anthropic's Verification Portal at https://portal.anthropic.com, create a free account there, and select **Company or organization**.

From that point you can follow the linking steps: open your linked accounts, click **Link account**, select your cloud, and enter the account's ID. You still need an admin of the cloud account to run the setup that grants verification access. That means an AWS account admin, a Google Cloud project owner, or an Azure directory admin and subscription owner.